**Q: Grouped by Slack channel, still getting a null channel. Why?**

A null is normal in three situations. In the legacy Claude Enterprise report `GET /v1/organizations/analytics/usage_report`, `slack_channel_id` is the Slack channel the usage originated from, such as `C0123ABCDEF`, and it is populated only when `slack_channel_id` is in `group_by[]`. Even with that grouping, the field is null for usage outside Slack, for some Claude Tag (Claude in Slack) usage that has no channel recorded, and for usage recorded before channel attribution was enabled. A null channel can therefore include Slack activity as well as usage from other products. The request needs an API key with the `read:analytics` scope, and new integrations should use `GET /v1/organizations/analytics/usage` instead.